Genius Council, Lex from SigmaStudioz's plugin in the Claude marketplace, builds opposition into its review of a decision. The plugin treats ten named problem-solving habits as council members, and according to its listing, one member argues the other side. Where members disagree, the listing says, the disagreements are presented together with what would settle them.